An analyst pricing an IPO has four close peers and a fifth that earns most of its money in other businesses and reports on a different fiscal calendar. A longer table looks more thorough, so he is tempted to keep it. The comps-analysis skill in Anthropic's financial-services repository, which teaches Claude to build comparable company analyses, advises otherwise. Under its principle "Comparability is king," it says it is better to exclude a company than to force a bad comp, meaning a peer that does not truly compare.

Two items on the skill's output checklist enforce this before delivery: all companies are truly comparable, and data is from consistent time periods. The skill flags different fiscal year ends and materially different business models as comparability issues, and says, "Better to have 3 perfect comps than 6 questionable ones." By that guidance, the fifth company comes out.